Logs from a warehouse inventory assistant show two figures for each request: the size measured beforehand and the size recorded once Claude answered. Now and then they disagree slightly, and the developer has spent an afternoon hunting for a bug in the prompt builder.

A small gap of this kind does not point to a bug. The number returned by the Claude API's token counting endpoint, `messages/count_tokens`, is an estimate. In some cases, the actual number of input tokens used when the message is created might differ from it by a small amount.

The `input_tokens` value from the count is still suited to planning around rate limits, costs and prompt length. The assistant's code should treat it as close, leave a little room below any hard threshold it enforces, and avoid checks that require the two figures to match exactly.